# Forum thread: giving one running session an extra MCP server

**Question.** I use Claude Managed Agents (beta). One long session, which references my saved agent configuration, turns out to need an MCP server I didn't include. If I update the agent, will the session get it? Could the update break my other sessions? And does any of this happen inside the container?

**Accepted answer.** Updating the agent won't reach that session, and it won't disturb the others either. A session pins an agent version when it is created. Adding a tool or tweaking the prompt produces a new immutable version, and sessions in progress carry on with the version they pinned. That is why editing an agent is safe while work is underway.

For your case, call `sessions.update()`. It changes `tools` or `mcp_servers` for one running session and leaves the agent object untouched. There is a limit to know about: `vault_ids` attaches at session creation only, so `sessions.update()` can't add it. If the run needs `vault_ids` it wasn't given, that has to be set when a session is created.

If future sessions should have the server too, change the agent with `POST /v1/agents/{id}` instead of creating a second agent. An update that changes the agent bumps the version. If you manage the agent with `ant apply`, edit its file and re-run that command instead, because an outside update makes the next `ant apply` refuse to run.

As for the container: each session has its own as a workspace, and it is where the agent's tools execute, meaning bash commands, file operations and code. The agent loop runs on Anthropic's orchestration layer.